**Two starting points compared: a legal artifact, or Word and Outlook**

In "How legal teams can get started with Claude," an on-demand Anthropic webinar, two ways of working with Claude on legal tasks are presented. They differ in where the work happens and in the steps a user follows.

*Where the work happens.* One route opens a ready-made legal artifact, meaning an interactive tool made for a particular job. The other stays in Word and Outlook, which Anthropic names as examples of the tools that teams already use.

*Which tasks are shown.* For artifacts, the tasks offered as examples are playbook review and a citation check. For Word and Outlook, the task is a review of counterparty paper followed by a reply.

*The order of steps.* An artifact comes with a built-in example, and the user tries that first. After that the user adds their own documents and shares the artifact with colleagues. The Word and Outlook workflow has two stages: the review of the counterparty's paper happens in Word with tracked changes, and drafting the reply follows in Outlook.

Alongside both routes, the webinar shows where Claude fits in legal work more generally. Claude's place in contract review, research and drafting is the first pass, working from the systems a legal team already has in use.